The same sentence of instructions can be shown or omitted depending on where a business places it. Added to a user message, it's readable by a customer's team that holds the bucket. Written in the system prompt, it's left out on Claude Platform, as output schemas are. Left out doesn't mean beyond reach: a bucket-holding customer who sends requests might infer the system prompt, so secrets have no place in it. The records that show or omit this text are Enterprise Frontier Safeguards (EFS) Transcripts, readable copies of prompts and responses.